**A teammate told me that batch jobs and cached reads are left out of the Claude API's limit on usage growth. Did they get that right?**

Yes, your teammate is right on both points. The limits in question are ramp limits, which cap how fast an organization's token usage on a model can grow on the Claude API. Anthropic's changelog entry "Claude API adds ramp limits" names two exclusions. Cache reads don't count toward ramp limits, and the Message Batches API isn't subject to ramp limits. Both statements concern ramp limits specifically, which are separate from your organization's rate limits.